Some tasks must be done in a set order, and some must have no step left out. When prompting a current Claude model such as Claude Haiku 4.5 or Claude 4.6 and later for either kind of task, break the instructions into a sequence of steps. Anthropic's prompting guidance names two ways to lay out that sequence: a numbered list or bullet points.